**Q: We'd like one person to look after our shared skills, plugins, and connectors in Claude Enterprise. What permission is that? I don't see one named "Skills."**

It's called Libraries, and you set it on the Permissions tab of a custom role. At "Can view," the member sees the organization's plugins and skills, marketplaces, publish requests, and connectors without being able to change them. At "Can manage," the member can add, edit, and remove organization-shared skills, plugins, and connectors.

Note that Libraries at Manage also includes directory management, which covers submitting and managing directory listings. Your maintainer needs Manage, must be in a group assigned to the custom role, and must have their role set to "Custom."